# How to Receive Zoom Webinar Registrations over WebSockets

These steps follow the WebSockets event reference in the Zoom plugin, a partner-built Claude plugin published in Anthropic's knowledge-work-plugins GitHub repository.

**Pick the events.** The reference lists six webinar events: `webinar.created`, `webinar.updated`, `webinar.deleted`, `webinar.started`, `webinar.ended` and `webinar.registration_created`. The last of these is triggered when someone registers for a webinar.

**Subscribe.** The events an app receives are configured in its Zoom Marketplace app:

1. Open **Feature** → **Event Subscriptions**.
2. Choose **WebSockets** as the method type.
3. Check the events you want, such as `webinar.registration_created`.
4. Save the subscription.

**Read the payload.** A registration event names the webinar by `id` and `uuid` and nests the person who signed up in a `registrant` object. That object holds `id`, `email`, `first_name`, `last_name` and `join_url`:

```json
{
  "event": "webinar.registration_created",
  "payload": {
    "account_id": "abcD3ojkdbjfg",
    "object": {
      "id": 9876543210,
      "uuid": "webinar-uuid-here",
      "registrant": {
        "id": "registrant123",
        "email": "attendee@example.com",
        "first_name": "Attendee",
        "last_name": "User",
        "join_url": "https://zoom.us/w/..."
      }
    }
  }
}
```

The attendee's address is therefore found at `payload.object.registrant.email`, while `payload.object.id` refers to the webinar itself.

**Adjust later.** According to the plugin's reference, subscriptions can be modified at any time and changes take effect immediately. An app that begins with registrations alone can add `webinar.started` or `webinar.ended` through the same four steps.